**I wrote a skill for Claude, tried it once, and the result was mediocre. I figured a properly written skill should work straight away, so did I botch it?**

Probably not. A skill, meaning the written instructions that Claude opens when a job matches them, seldom comes out right on the first attempt, and revision is the normal path. Run the skill and assess the output with your own judgment. Then rework that output until it is what you wanted, and show the better version to Claude. Finish by asking Claude what it would change in the skill's instructions so that it does better next time. Claude Academy's AI Fluency for Scientists (beta) course teaches this loop as a hands-on exercise.